A warehouse forecasting job on Azure Kubernetes Service called Claude reliably until the tenant administrators changed how long sign-in tokens last. Since then, every exchange has returned `401` with `Authentication failed`.

The job uses Workload Identity Federation with Entra Workload Identity, exchanging a Microsoft Entra `client_credentials` token for an Anthropic access token. The federation issuer, Anthropic's record of the tenant, limits accepted token lifetime through `max_jwt_lifetime_seconds`. The **Connect workload** wizard's **Microsoft Entra** tile sets it to `7500`. A tenant token-lifetime policy or Continuous Access Evaluation (CAE) can push the token past 7,500 seconds, and exchanges then fail until the limit is raised.

To confirm, decode the token and compute `exp` minus `iat`. If the result exceeds 7,500, edit the issuer on the **Issuers** tab of the Claude Console's Workload identity page and raise `max_jwt_lifetime_seconds` to match.